Showing Claude's words on screen as they arrive requires picking the text pieces out of the stream's events. With the Anthropic Go SDK's `client.Messages.NewStreaming`, this takes two nested type switches, each on a value returned by `AsAny()`. The event is narrowed first, then its `Delta`; the cases to match are `anthropic.ContentBlockDeltaEvent` and `anthropic.TextDelta`, and the value printed is `deltaVariant.Text`.

```go
event := stream.Current() // inside for stream.Next()
switch eventVariant := event.AsAny().(type) {
case anthropic.ContentBlockDeltaEvent:
    switch deltaVariant := eventVariant.Delta.AsAny().(type) {
    case anthropic.TextDelta:
        fmt.Print(deltaVariant.Text)
    }
}
```